**I run Claude Code in GitHub Actions with the env scrub on, and its commands can still see `GITHUB_TOKEN`. Is that a bug?**

That's intended. The subprocess environment scrub, enabled with `CLAUDE_CODE_SUBPROCESS_ENV_SCRUB=1`, removes credentials from the processes Claude Code starts, but it deliberately keeps `GITHUB_TOKEN`, `GH_TOKEN`, `GH_ENTERPRISE_TOKEN` and `GITHUB_ENTERPRISE_TOKEN`. Keeping them lets `gh` and scripts that call the GitHub API continue to work.

Since the token stays readable, limit what it can do: grant the GitHub Actions job only the narrowest `permissions` it requires. If you want a GitHub token gone from the environment that sandboxed Bash commands start with, add a `deny` entry under `sandbox.credentials`.